The policy-monitor skill in Anthropic's claude-for-legal repository tells Claude to read the company's actual AI or acceptable use policy document, not only the stored commitments. The path appears under **AI policy document** in the `## Outputs` section of `~/.claude/plugins/config/claude-for-legal/ai-governance-legal/CLAUDE.md`. The reason is that the commitments kept in that config file are a summary, whereas the actual document is authoritative when suggesting edits to the policy.